**Hi! First week with Claude Managed Agents. Our agents need an environment, stored credentials, a skill and some memory. One team is on AWS, another on Google Cloud. Can both describe all that in Terraform?**

Yes. On Claude Platform on AWS and on Claude Models on Google Cloud (Anthropic managed), the Anthropic Terraform provider manages each piece you named:

* agent: `anthropic_beta_agent`
* environment: `anthropic_beta_environment`
* stored credentials: `anthropic_beta_vault` and `anthropic_beta_vault_credential`
* skill: `anthropic_skill`
* memory: `anthropic_beta_memory_store` and `anthropic_beta_memory`

Any data sources that these resources have are usable too. Types with `beta_` in the name call a beta API. Both teams can also use `anthropic_workspace`, `anthropic_external_key` and `anthropic_telemetry_destination`, which work on the two platforms.